**Q: Checking my understanding before I build the menus: a co-host in a Zoom meeting usually can manage running breakout rooms but doesn't get the role for creating them. Correct?**

Correct for the typical case. The Zoom plugin's breakout rooms guide, in Anthropic's `knowledge-work-plugins` repository, gives these typical role combinations for the Zoom Windows Meeting SDK:

- **Host**: Creator + Admin + Data
- **Co-host**: Admin + Data
- **Regular participant**: Attendee + Data

Creator is the role that creates and modifies rooms, and only the host's combination has it. Admin manages running rooms and is shared by host and co-host. Data, which reads room info, assignments and names, appears in all three. A regular participant's Attendee role covers joining an assigned room and requesting help from the admin.